**I found a file called the Contact Center Web 5-Minute Preflight Runbook. Where does it come from, and when would I use it?**

It belongs to the partner-built Zoom plugin in Anthropic's knowledge-work-plugins GitHub repository, a Claude plugin for planning, building and debugging Zoom integrations. The file is `RUNBOOK.md`, and it sits under `skills/contact-center/web/` inside `partner-built/zoom-plugin`. It is a checklist for a Zoom Contact Center web integration, and its opening instruction is "Use this before deep debugging." You work through it first to confirm basics such as credentials, lifecycle order and event handling, and you move to a deeper investigation after those checks.